A bare request to move something from one page into another menu item got more than the move: Claude Opus 4.6 added details the engineer hadn't known he wanted and "anticipated my next ask and just did it." That account, published by Anthropic on February 9, 2026, came from Staff Engineer Paulo Arruda. His company, Shopify, started its pre-launch testing by putting the model into iterative planning loops that its engineers had previously built around Claude.